`claude_skill_replaced` is the Claude Compliance API activity type, with object `ClaudeSkillReplaced`, that records a skill being replaced. It appears in the feed returned by `GET /v1/compliance/activities`. Its `skill_version` field, an optional string that can be null, holds the version of the skill after the replacement. A skill that works as a plugin does not generate this activity; `claude_plugin_version_created` is recorded for it instead.

```
GET /v1/compliance/activities?activity_types[]=claude_skill_replaced
```